**Q: I'm new to this. When my Zoom video app has lots of people on screen, what quality should each person's tile be?**

That depends on the layout. The HD Video Resolution guide in the partner-built Zoom plugin (Anthropic's knowledge-work-plugins repository) recommends a quality level for each view type in Zoom Web SDKs. In Speaker View, give the active speaker 720p or 1080p and show the other participants at 180p. In a 3×3 gallery, use 360p for everyone, including whoever is talking. For a 5×5 gallery, drop everyone to 180p. Small thumbnails should also be 180p for all participants. Under these recommendations, HD goes only to the active speaker in Speaker View, and no gallery layout uses it.